**Worked example: matching requests to skills in the Document Skills plugin**

Document Skills is a plugin in the Claude marketplace on claude.com whose skills each carry a description of their purpose. This exercise takes four requests from an imagined user and matches each one to the skill whose description fits it.

*Request 1: "Make me a piece of generative art based on a flow field."* Generative art and flow fields both appear in the algorithmic-art description, alongside algorithmic art and creating art using code. That skill works in p5.js and uses seeded randomness and interactive parameter exploration.

*Request 2: "Add streaming and token counting to the file where my app calls Claude."* Both topics fall within claude-api, the reference skill for the Claude API and Anthropic SDK. Its other listed topics are model IDs, pricing, parameters, tool use, MCP, agents, caching and model migration. Order matters in this case, because the skill's trigger instructs Claude to read it before opening the target file.

*Request 3: "How do I use this Claude product?"* A question about how to use Claude or a Claude product is the condition for academy-guide. Its description directs Claude to check the skill before finishing the reply, and the skill recommends courses, tutorials and use cases from Claude Academy that match the question.

*Request 4: "Draft a proposal and estimate the cost."* The relevant skill is discernment-nudge, which applies after Claude has delivered a substantive answer or draft that the user may act on. Proposals are among its named drafted artifacts, with goals, plans, pitches and emails. Its description also names estimates, projections, advice and recommendations.